Users who pause 20 minutes between messages outlast the 5-minute lifetime that a Claude Messages API request gets by default from a top-level `cache_control` field. An hour-long entry can be bought at twice the base input token price for the tokens written:

```json
{ "cache_control": { "type": "ephemeral", "ttl": "1h" } }
```

This setting is the 1-hour TTL (time to live) option of automatic caching, which works on every platform except Amazon Bedrock (`bedrock-runtime`).